**Q: How does launch-your-agent handle "run it when I ask" versus "run it every week"?**

Q5 of the launch-your-agent interview, "Cadence", maps those answers to two Claude Managed Agents mechanisms. "When I ask" means plain sessions: you create a session and send the kickoff that starts the work, which is fine for a first version and for testing. A recurring schedule, such as nightly or weekly, means a scheduled deployment. The deployment has a cron `expression`, an IANA `timezone`, and `initial_events` that carry the kickoff. The guide advises testing a scheduled deployment instantly with the manual `run` endpoint before trusting the cron to fire it.